The term refusal means a decline by a safety classifier, and Claude Managed Agents gives it a fixed effect on a session. The turn in progress ends, and the session's status becomes idle. An application finds out through the `session.status_idle` event, where the turn counts as refused if either `stop_reason.type` or `stop_details.type` has the value `refusal`.